**Can a script get Claude Code's next-prompt suggestions with `-p`?**

*I'm wrapping Claude Code in print mode and want to show users a suggested follow-up. Nothing like that shows up in the output.*

Print mode doesn't generate prompt suggestions unless you ask for them. Add the `--prompt-suggestions` flag together with these options:

```text
-p "<prompt>" --output-format stream-json --verbose --prompt-suggestions
```

Claude Code then emits a `prompt_suggestion` message following each turn that generates a suggestion. Write your wrapper so that it tolerates turns without one. The generator still skips very short conversations and cold prompt caches in print mode, which means that one short `-p` query can finish without any `prompt_suggestion` message even though the flag is present.